An events coordinator deleted a cluttered chat room and made a fresh one with the same name. Now Mateo, who looks after the company's Claude Tag gateway sample, hears that requests from that room are refused.

A Claude Tag agent's identity is tied to its channel. Deleting and recreating a channel, even with the same name, creates a new agent with a new subject, the token value that identifies it. Pinned mappings in anthropics/claude-tag-wif-gateway-sample then stop matching with no other warning.

Mateo's fix has three steps. He reads the new subject from the authorization log, where the recreated channel's first request is logged as `unmapped_subject`. He checks that it starts with his organization's Subject prefix, `wimse://identity.anthropic.com/org/<YOUR_ORG_ID>/agent/`. Then he updates the entry in `config.yaml`. An organization mapping under `organization_principals` keeps working across recreation.